**Q: After running `query()` in Python, where do I get the conversation's ID so I can find it again?**

It arrives on the `ResultMessage`. Iterate over the messages that the Claude Agent SDK's `query()` yields and read `session_id` when that type appears:

```python
from claude_agent_sdk import ClaudeAgentOptions, ResultMessage, query

async def run_one_turn(prompt: str) -> str:
    opts = ClaudeAgentOptions(max_turns=1, allowed_tools=[])
    session_id = None
    async for msg in query(prompt=prompt, options=opts):
        if isinstance(msg, ResultMessage):
            session_id = msg.session_id
            print((msg.result or "")[:80])
    if session_id is None:
        raise RuntimeError("No ResultMessage received; check API key and SDK version.")
    return session_id
```

The final text is in `msg.result`. It may be empty, which is why the code guards it with `msg.result or ""`. If no `ResultMessage` ever arrives, check your API key and SDK version.